**Self-test: operating the token and certificates of an MCP tunnel**

The questions concern MCP tunnels on Claude Platform (research preview), managed in the Claude Console by someone with the organization's admin role. The tunnel token is what your stack dials in with, and CA certificates are registered on the tunnel's detail page.

**1. A colleague pastes a private key into the Add certificate window. What happens?**
The window rejects it. It also rejects content that is not a `BEGIN CERTIFICATE` block.

**2. Which inputs does that window accept?**
A `.pem`, `.crt`, or `.cer` file picked with **Choose file**, a file dragged onto the text area, or a pasted PEM block. The file must be 8 kB or smaller.

**3. How many certificates can be active together, and why?**
Two, so that rotation needs no downtime. The new certificate is registered beside the old one, the proxy is redeployed with the new key pair, and **Revoke** is clicked on the old row once traffic is confirmed to be flowing.

**4. Does a revoked certificate disappear?**
No. It stays in the list with a **Revoked** badge.

**5. What does Rotate token do to live traffic?**
It invalidates the current token and issues a new one, but established cloudflared connections are not cut. You redeploy with the new token and let the old connections drain.

**6. Where can you find out whether the token was viewed or changed?**
In the organization's Compliance API activity log, which records each reveal and each rotation.